# Decision Guide: Which Claude Code 2.1.314 Setting Fits the Situation

Each case below pairs a situation with the setting that Claude Code version 2.1.314 added or changed for it.

**You want Claude's edits confined to the working directories.** Use `permissions.blockWritesOutsideWorkingDirectories`. Write, Edit and NotebookEdit will turn down paths outside those directories. Because this holds in every permission mode, it is the choice when the boundary should not depend on the mode a session is in.

**You run the Claude apps gateway and one upstream is meant for certain teams.** Give that upstream a `groups` list of IdP (identity provider) groups. Developers outside the listed groups are not sent there, and that stays true on failover. The list is optional.

**You restrict models and wonder how flagged requests end.** Look at what `ANTHROPIC_DEFAULT_OPUS_MODEL`, `availableModels` or `deniedModels` leaves available. If the result is only an older Opus model, or none, a flagged request is retried on another model and does not finish in a refusal.

**You want hyperlinks turned off.** Any of these three values does it:

```
FORCE_HYPERLINK=false
FORCE_HYPERLINK=no
FORCE_HYPERLINK=off
```

Before 2.1.314 the same values switched hyperlinks on.

**You have a custom `which` alias or function in your shell.** Expect the Bash tool to go without it. The tool's shell clears an inherited `which` alias or function, so `which` resolves to the system command or the zsh builtin.